An IT generalist at a fitness company keeps an inventory of what each integration can call, and he has been asked to add the link between Claude and the company's ClickFunnels account. He needs the exact tool names.

The ClickFunnels connector for Claude provides eleven tools:

- `create`
- `current_workspace`
- `describe_category`
- `destroy`
- `fetch`
- `list`
- `list_workspaces`
- `read_action`
- `switch_workspace`
- `take_action`
- `update`

Three of the names refer to workspaces: `current_workspace`, `list_workspaces` and `switch_workspace`. None is named after a single area such as funnels, contacts or courses. The connector uses a discovery-based design, in which Claude first explores what is available in a category and then reads, creates or updates records for the user.